Her train is about to enter a stretch with no signal, and a developer of a choir-rehearsal planner still has her laptop attached to a working agent. She wants to leave without halting the job, and she is unsure which key does what.

In the terminal view of `ant beta:sessions connect` (`ant` CLI 1.32.0 or later), leaving and stopping are separate actions. Ctrl+C detaches the terminal and nothing more; Ctrl+D does the same when the input line is empty. The Claude Managed Agents session continues to run, and running the command again later loads its full history.

Esc is the key that affects the agent. Pressed while the agent is running, it sends a `user.interrupt` event. She therefore presses Ctrl+C to step away, and would use Esc only to cut the agent's current work short.